An operations lead at a chain of dental clinics keeps getting surprised when equipment leases and software subscriptions come up for renewal. He wants the upcoming dates laid out on a calendar instead of buried in individual agreements, all of which are stored in Ivo.

For this he can use the Ivo plugin from the Claude marketplace, which connects Claude to Ivo. The plugin includes a skill named `renewal-calendar`, and its purpose is to build renewal calendars. Once he has connected with his workspace's MCP URL and OAuth, he can ask Claude to build a renewal calendar using the `renewal-calendar` skill. He needs a paid Ivo account with Intelligence access, plus permission to the contract rooms that hold the leases and subscriptions. The same plugin also lets him ask contract questions and retrieve extracted data with supporting quotes.